**If I mistype a model name in the analytics filter, I'll get a 400, right? I use that as validation.**

That is true only of the legacy Claude Enterprise reports, where a `models[]` name that isn't recognized causes a 400 error. The beta Usage and Cost Analytics API (`/v1/organizations/analytics/usage` and `/v1/organizations/analytics/cost`) treats an unknown name differently: it matches nothing, and no error points to it.

After you migrate, a typo in `models[]` shows up as missing rows instead of a failed request. An empty result could therefore mean a misspelling instead of zero usage. Check model names in your own code before sending them, and compare the spelling first when an expected model is absent from a report.